**I work the support queue, not the code. One customer's Claude requests get turned away while everyone else's work. What should I ask engineering to look at?**

Ask whether that customer's user profile has an open restriction or ban. A user profile is the record that a customer's Claude requests are attributed to, and both Amazon Bedrock and Claude Models on Google Cloud (Google managed) can refuse requests for a profile in that state. One caveat matters if your profiles were created in an organization on Claude Platform on AWS: profiles there don't always report restrictions or bans. Have engineering look at the ID's format as well. Google managed rejects a malformed ID with a `400`, and Bedrock does the same on requests that can carry an ID.